A nursing student uses Claude almost entirely on her iPhone. At the end of term she wants a copy of all her study chats, and she scrolls through every menu in the app without finding a way to get one. The option is missing because a Claude data export cannot be run from Claude for iOS, and the same is true of Claude for Android.

She needs the Claude web app or Claude Desktop, where individual users can export their user information and chat history. The steps are short:

1. Go to Settings > Privacy.
2. Click "Export data".

Claude processes the request and then sends a download link to the email address associated with her account. She must be signed in to that account when she uses the link.